**Forced tool use: the thinking mode changes the result**

Forced tool use, where a Claude API request requires a tool call, interacts with each thinking mode differently. With extended thinking (`thinking.type` `"enabled"` plus `budget_tokens`) the combination returns an error. With adaptive thinking (`thinking.type` `"adaptive"`) there is no single rule, and the result depends on the model. A migrated request that forces tool use should therefore be checked against the specific model it calls, for example Claude Sonnet 4.6.